To make an agent read-only, take away every tool that can write. The Claude Cookbook's scheduled repository reviewer does this in the Python Claude Agent SDK by giving its agent only `Read`, `Glob` and `Grep`. The option that controls which built-in tools the agent has is `tools` on `ClaudeAgentOptions`. Pre-approving calls so they skip the permission prompt is a different job, handled by `allowed_tools`.

```python
from pathlib import Path
from claude_agent_sdk import ClaudeAgentOptions

repo = Path("demo_repo").resolve()
options = ClaudeAgentOptions(
    tools=["Read", "Glob", "Grep"],                       # what exists
    allowed_tools=[f"Read(/{repo}/**)", "Glob", "Grep"],  # what runs unprompted
)
```